Ten seconds is the budget that a Claude Code mod hook has for its own code, and that is much too little for a person to read a report and answer. Time inside a `$` call, however, is not counted. A hook can use that exemption by looping on a short wait until the `onPress` of a button records the user's choice:

```js
$.process.run(["sleep", "0.25"])
```

The limit and the workaround are both described in the README of Blast Radius, the mod that holds risky shell commands this way.